# Worked Example: An Administrator Upgrades Through Claude Code 2.1.229 and 2.1.232

An administrator runs a gateway, a Windows self-hosted runner and developer sandboxes for Claude Code, and upgrades them to 2.1.232.

The gateway fails at boot. One `email_domain` value contains an `@`, which 2.1.232 treats as malformed, as it does values that are empty or contain whitespace or commas. An empty entry in `admin.admin_groups` or `managed.policies[].match.groups` has the same effect. Earlier versions let such values silently match no one or grant admin access. A misspelled key in the `desktop:` overlay also stops the boot, because the overlay is validated at boot against Desktop's own schema and unknown or invalid keys fail. The overlay accepts every released Desktop setting, where it once took 11 hand-listed keys.

Once running, the gateway sends SSE (server-sent events) keepalive pings in streaming responses during long thinking pauses. Added in 2.1.229, the pings prevent idle-timeout disconnects on Vertex and Bedrock upstreams.

The Windows runner needs an explicit `--base-dir` at startup. That requirement dates from 2.1.229, and no default checkout directory exists on Windows.

Running `/doctor` flags an ambiguous IPv6 spelling in a sandbox network domain list. Version 2.1.229 enforces such spellings fail-closed and brackets IPv6 literals, as in `[::1]:443`.

A developer then reports that `/commit-push-pr` did not auto-approve a `--force` command. This also came with 2.1.229, which ended auto-approval for git/gh commands with dangerous flags, among them `--amend` and `--no-verify`.

The organization has Fable access, so `/advisor` offers Fable 5 as an advisor again under 2.1.232, with usage-credits consent set up through `/model fable`.